**Five skills and one agent for scraping and Actor work**

Developing Actors (Apify's serverless cloud programs), converting existing projects into them, generating their output schemas, adding Apify to an existing application and scraping web platforms each have a skill of their own. In that order, the five are `apify-actor-development`, `apify-actorization`, `apify-generate-output-schema`, `apify-sdk-integration` and `apify-ultimate-scraper`. A single agent called `apify` accompanies them, and all six components ship in the Apify plugin for Claude.